**Code review: reading citations from a Claude API response in Python**

The code under review prints the sources behind an answer from `claude-sonnet-5-5`, produced by a `client.messages.create` call with citations enabled on the documents.

```python
for content in response.content:
    for citation in content.citations:
        print(citation.start_page_number)
```

**Comment 1: the loop assumes every block has citations.** With the citations feature on, the Claude API splits the answer into several text blocks in `response.content`. Blocks backed by a source document carry a `citations` list, sometimes with several entries, but other text blocks have no citations. The Claude Cookbook's Citations notebook guards against this by testing `content.type == "text"` first and then `hasattr(content, "citations") and content.citations`.

**Comment 2: page numbers belong to one citation type.** The fields `start_page_number` and `end_page_number` come with citations of type `page_location`, the format used for PDF documents. A plain text document yields citations of type `char_location`. Check the type before reading page fields.

**Comment 3: the most useful fields are ignored.** A citation object has a `type`, a `cited_text` holding the passage taken from the document, and a `document_title` naming that document.

Suggested revision:

```python
for content in response.content:
    if content.type == "text":
        print(content.text)
        if hasattr(content, "citations") and content.citations:
            for citation in content.citations:
                print(citation.type, citation.document_title, citation.cited_text)
                if citation.type == "page_location":
                    print(citation.start_page_number, citation.end_page_number)
```

The revised loop prints every text block, lists citations only for blocks that have them, and reads page numbers only for PDF citations.